A consultant auditing a retailer's Claude setup knows that about 300 workspaces were added to one telemetry destination, yet his request shows only 20. Fetching the rest 20 at a time would take around fifteen calls.

Twenty is the default page size of the Claude API's List Telemetry Destination Workspaces endpoint. The optional `limit` query parameter sets how many entries come back per page and accepts values between 1 and 1,000. A larger value fits his whole list into one response:

```bash
curl "https://api.anthropic.com/v1/organizations/telemetry_destinations/$DESTINATION_ID/workspaces?limit=1000" \
    -H 'anthropic-version: 2026-10-21' \
    -H "Authorization: Bearer $ANTHROPIC_API_KEY"
```

He still checks `next_page` in the response. It is null on the last page, and otherwise it holds the cursor for the next one. A list longer than 1,000 entries needs more than one request.